# Timeline: the life of `SDL2VideoRenderer` in Zoom's Linux Video SDK guide

`SDL2VideoRenderer` is an example class in the Video SDK Linux guide of the Zoom plugin, part of Anthropic's knowledge-work-plugins repository. It displays the raw YUV420 frames that the Linux SDK delivers. According to the guide, SDL2's advantage is native support for YUV textures, which removes the YUV-to-RGB conversion step entirely.

**Construction.** The constructor calls `SDL_Init(SDL_INIT_VIDEO)`, opens a resizable 1280x720 window titled "Zoom Video", and creates a renderer with `SDL_RENDERER_ACCELERATED`. No texture exists yet.

**First frame.** When `onRawDataFrameReceived` runs and finds no texture, it creates one sized to the stream:

```cpp
if (!texture_ || width_ != width || height_ != height) {
    if (texture_) SDL_DestroyTexture(texture_);
    texture_ = SDL_CreateTexture(renderer_, SDL_PIXELFORMAT_IYUV,
                                SDL_TEXTUREACCESS_STREAMING, width, height);
    width_ = width;
    height_ = height;
}
```

**Every frame.** The three planes go straight into the texture, Y with `width` and both U and V with `width / 2`, and the result is presented:

```cpp
SDL_UpdateYUVTexture(texture_, nullptr,
                    (Uint8*)data->GetYBuffer(), width,
                    (Uint8*)data->GetUBuffer(), width / 2,
                    (Uint8*)data->GetVBuffer(), width / 2);

SDL_RenderClear(renderer_);
SDL_RenderCopy(renderer_, texture_, nullptr, nullptr);
SDL_RenderPresent(renderer_);
```

**A change of size.** If the stream's width or height differs from the stored values, the same check destroys the old texture and builds a new `SDL_PIXELFORMAT_IYUV` streaming texture at the new dimensions.

**Destruction.** The destructor destroys the texture, then the renderer, then the window, each only if it exists, and finishes with `SDL_Quit()`.